Kenji logs tool activity from callbacks in his Python Claude Agent SDK app. He pairs each "before" entry with its "after" entry by timestamp, and when a helper agent finishes, he cannot tell which one it was.

The callbacks are hooks, and version 0.1.29 of the Python SDK added missing fields to their existing types:

- `PreToolUseHookInput` and `PostToolUseHookInput` each gained `tool_use_id`.
- `SubagentStopHookInput` gained `agent_id`, `agent_transcript_path` and `agent_type`.
- `PreToolUseHookSpecificOutput` gained `additionalContext`.
- `PostToolUseHookSpecificOutput` gained `updatedMCPToolOutput`.

On 0.1.29 or later, Kenji records `tool_use_id` in both the pre-tool and post-tool hooks instead of relying on timestamps. In his subagent-stop hook he logs `agent_id`, `agent_type` and `agent_transcript_path`. The two output fields, `additionalContext` and `updatedMCPToolOutput`, belong to what his pre-tool and post-tool hooks return.